`bill_to` set to `self` marks a Claude API request as one that your own organization pays for. It matters for Linked billing, the beta Claude Platform OAuth feature that charges usage in your product to a customer's Claude organization, because Message Batches can't bill a customer. Give each request in a batch `bill_to` set to `self`, or omit `billing_policy`, and Anthropic bills you as usual. One exception applies: an organization that Anthropic has limited to billing customers must bill every model request to a linked user profile (its record for a customer), so it can't use Message Batches.